**Prompt review: tightening a Claude NDA playbook setup**

A reviewer submitted these drafts for a Claude project, a workspace whose files and instructions carry into each chat started there.

```
Project instructions: You review NDAs for our legal team.
Chat message: Review this NDA and tell me if it's okay.
```

**Comments on the instructions**

1. State which side the team signs as, for instance the receiving party unless told otherwise.
2. Name the playbook file, such as nda-playbook-v3.docx, and limit the review to its positions.
3. Require a full read, schedules included, before anything is reported.
4. Ask Claude to name any referenced document that it cannot open.
5. Rule out legal conclusions that lack support in the playbook.

**Comments on the message**

1. "Okay" is not a decision. Request an opening recommendation with three options: sign as is, sign with changes, or escalate.
2. The message asks for nothing traceable. For each playbook position, request the clause quoted with its section number, whether it meets the position, and a risk rating of high, medium, or low.
3. Deviations need something usable: the fallback wording and one plain-English line for the deal team.
4. Gaps should be visible. Ask for "no clause found" plus the sections read whenever nothing addresses a position.
5. Close with a list of items for a lawyer's decision, then sources and assumptions.

**Alternative to consider**

Claude's Legal plugin, once added, already includes a prewritten skill for playbook review. Typing `/review-contract` in a chat checks a contract against the organization's negotiation playbook, with deviations flagged, redlines generated, and an analysis of business impact.